A lesson length of 45–60 minutes, universal access design and the Next Generation Science Standards (NGSS) are defaults applied to a science plan without comment. Questions to the teacher are reserved for missing key information. A missing grade level comes first, a missing topic or standard second, unit position third when it would be helpful context, and the state last when it is not inferable; Claude infers the rest. These defaults and priorities are set in the science reference file of the `k12-lesson-plan-creation` skill in anthropics/k12-teacher-skills.